**Memo to new workspace administrators: where a Bundle is attached decides who edits it**

Welcome to Claude Tag administration. A Bundle groups instructions, repositories, plugins, credentials, and domain entries. Our automation edits Bundles through the Claude Tag API, which is in beta and limited to Claude Enterprise organizations. Before you attach a Bundle somewhere new, check whether automation can still edit it afterward.

These attachments leave a Bundle editable through the API:

* Channels
* Group direct messages
* Workspaces
* Slack defaults, set on Claude Tag's **Slack** page in claude.ai

A channel rule, which applies a Bundle to channels by name, is also compatible with API changes.

Most other attachments are unsupported. Attaching a Bundle to a project, or to an Enterprise Grid as a whole, makes the API answer content changes with `400` and `bundle_attachment_not_supported`. The single exception is deleting the Bundle's credentials, which still works.

Such an attachment can be hard to spot from a script. A Bundle target is the API's record of a Bundle attached to one Slack channel or workspace, and most unsupported attachments have no target. A listing of the Bundle's targets might look ordinary while updates fail.

Edits to those Bundles happen in claude.ai, where roles matter. Organization owners and Claude Tag admins create, edit, and delete Bundles. Deleting a Bundle that a channel rule applies is reserved for an organization owner, so a Claude Tag admin can't do it. Channel managers and on-call members can make limited changes to some Bundles.